**Q: How do I actually set annotations on an MCP tool? We have servers in both TypeScript and Python.**

Annotations are hints the host uses for UX, and the `build-mcp-server` skill's tool-design reference (`mcp-server-dev` plugin) shows both languages. TypeScript uses the `annotations` field of `server.registerTool`:

```typescript
server.registerTool("delete_file", {
  description: "Delete a file",
  inputSchema: { path: z.string() },
  annotations: { destructiveHint: true, idempotentHint: false },
}, handler);
```

Python passes them to the `@mcp.tool` decorator:

```python
@mcp.tool(annotations={"destructiveHint": True, "idempotentHint": False})
def delete_file(path: str) -> str:
    ...
```

The reference also advises marking every read tool `readOnlyHint: true`, meaning it has no side effects, and pairing this with the read/write split advice in `build-mcpb/references/local-security.md`.